Some questions are easier to answer with a picture than with a paragraph. When a diagram, a chart or an interactive display would explain a point better than prose, Claude can create one on the spot and place it inline within its reply. Each one is built from scratch around the particular question being asked. This capability is called custom visuals, a beta feature offered to all Claude users in chat and in Cowork on web and desktop.